An HR onboarding specialist notices that people who joined after the company's Claude launch missed every workshop. Weeks later, some still haven't linked a single work tool. She wants concrete items for their first day.

Anthropic suggests building Claude into new-hire onboarding with a Day-1 checklist:

1. Install the Claude desktop app, if the person's work needs files and applications on their computer or if the organization requires it.
2. Authenticate 3 connectors, which give Claude access to tools such as Slack, Google Drive or Salesforce.
3. Install the department plugin, a package of skills and connectors distributed to the team.
4. Run that plugin's flagship skill, a skill being instructions that tell Claude how to do a specific task.

The first item is conditional. A hire who doesn't need local files or applications can skip the desktop app unless the organization requires it.